**I always figured Remote Control in Claude Code was just a cloud session under another name, sandboxed VM and all. Is it?**

They work differently. In a Claude Code Remote Control session, the web interface connects to a Claude Code process running on your local machine. All code execution and file access stay local, and no cloud VMs or sandboxing are involved. A cloud session, by contrast, runs by default in an isolated, Anthropic-managed virtual machine.

Some data does leave your machine with Remote Control. Session traffic travels through the Anthropic API over TLS, and while you are connected, the session transcript is stored on Anthropic servers so that the conversation syncs across your devices.